Customers should be able to tell what they are interacting with, and a broad sentence such as "we use AI to improve our products and services" does little to tell them. If an AI Impact Assessment (AIA) has approved an AI feature for customer support drafts, that sentence covers it only technically, and more specific wording is advised. The scenario serves as the illustration of an ADVISABLE update in the ai-governance-legal plugin's policy-monitor skill, found in anthropics/claude-for-legal.